Minutes after Aiko reverted her university lab's Claude Code sign-in service to an older build, several researchers reported that their requests were failing with a `400`. She had cleaned up the config and rolled back in one sitting.

Claude apps gateway needs a waiting period when a deployment that has the `admin.billing_group_tag` key goes back to a version earlier than v2.1.327. The order is:

1. Remove the `admin.billing_group_tag` key.
2. Redeploy.
3. Wait for `session.ttl_hours` to pass.
4. Roll back to the earlier version.

Skipping the wait means that requests which still send a group can fail with a `400`. For each affected developer, the failure can last until their sign-in renews or they run `/login`. Aiko's researchers can therefore run `/login` in Claude Code now, and she can build the wait into her next rollback plan.